**Avoiding conflicts with the next codegen push**

To avoid a conflict with the next push from the code generator, contributors to the Anthropic SDK for Python keep generator-owned files out of their feature-branch commits. This is one of the commit rules in CLAUDE.md, the contributor guide of anthropics/anthropic-sdk-python, which puts it as "Don't commit generator-owned files." The rule covers generator-owned files in general, and the file it names explicitly is `.stats.yml`.